**Q: Which beta header covers custom tools in Managed Agents self-hosted sandboxes? My team is on Claude Platform on AWS, in case that changes it.**

The beta header is `managed-agents-2026-04-01`. Custom tools in self-hosted sandboxes are part of Claude Managed Agents, and the feature's status is beta on both the Claude API and Claude Platform on AWS, so your platform is supported, with beta status.

What the feature gives you is a way to let your sandbox's worker run tools that you wrote. The agent emits an `agent.custom_tool_use` event, the worker runs the tool inside your sandbox, and it posts the matching `user.custom_tool_result` event back to the session.